**Do I need a render hook just to change message bubbles in Claude Code Desktop?**

All I want from my mod is a different font and bubble look for messages in the Desktop app. Writing JavaScript for that feels like overkill.

**Answer:** You can skip the hook. To change the bubbles and font of messages in the Claude Code Desktop app, style the messages with a theme.

The other route is a `ui.render` hook, the function Claude Code runs when it's about to draw part of its interface, filtered on `UserMessage` or `AssistantMessage`. Those two sites work in the terminal, the Desktop app, and the VS Code extension. For bubbles and font in the Desktop app, the theme is enough.